**Handing the server API key to our homegrown worker through an env var seemed tidy. A colleague says that's a leak in self-hosted Claude Managed Agents. Is she right?**

She is. When your own worker has the server API key in an environment variable, agents can read it. Fix it in this order:

1. Remove the key from the worker.
2. Replace the server API key with the same procedure used for the sample key: stop clients and workers, wait for sandboxes to save their memory store files, generate a key with `openssl rand -hex 32`, set `CMA_SERVER__API_KEY`, save the logs, and restart the servers.
3. Replace your environment keys too.

You can do this before you upgrade. The exposed key stays valid until you replace it.